**None of the Claude API starter programs contain a key. Surely I have to paste mine into the client constructor?**

You don't. The quickstart clients are built with no key argument:

- Java: `AnthropicOkHttpClient.fromEnv()`
- PHP: `new Client()`
- Ruby: `Anthropic::Client.new`
- Rust: `Client::from_env()?`

The Anthropic SDKs find credentials outside your code. One option is an environment variable that they read automatically:

```bash
export ANTHROPIC_API_KEY="sk-ant-..."
```

The other is to sign in with the `ant` CLI by running `ant auth login`, which is recommended for local development. Watch the order: your CLI sign-in is used only when `ANTHROPIC_API_KEY` isn't set. If you sign in inside WSL on Windows, run your program in WSL too so that it finds the sign-in.